AI Fluency for Scientists (beta) on Claude Academy explains how to refine a benchmark decision rule, meaning a rule for what you will change once a benchmark item passes reliably. Pick the rule that matters most to you and push back on it by asking what would go wrong if you acted too early. The more a mistake would cost, the more passing runs in a row you should require. Keep any check that protects patients or that a regulator requires.